Where should a math-tutoring app slice its history? Its developer wants early lessons condensed and the last two question-and-answer rounds left intact, along with Claude's thinking blocks.

Keep-tail compaction, in beta on the Claude Messages API (header `compact-2026-09-04`), summarizes the messages before a cut point that the developer picks and keeps the rest verbatim. When thinking blocks go back to a model with preserved thinking, one of the conditions for kept thinking limits where that cut may fall. A cut between an `assistant` reply and the next `user` message satisfies it. In Python, with each turn being one `user` message and one reply:

```python
KEEP_TURNS = 2
split = -2 * KEEP_TURNS
older, recent = history[:split], history[split:]
```

Here `recent` begins with a `user` message. Only `older` goes into the compaction request. The other conditions for kept thinking must still hold.